**Design note: cost control on Claude Platform on AWS**

*Billing model.* Claude Platform on AWS charges through AWS Marketplace. Consumption is measured in Claude Consumption Units (CCUs) with hourly metering, and the invoice arrives monthly in arrears as part of the AWS bill. Nothing is prepaid. With no CCU balance and no commitment, we can't control cost by letting credits run out, so we use spend limits.

*Control.* Someone with the Claude Console Admin role sets monthly limits at `platform.claude.com/spending/spend-limits`. Limits are in US dollars at list prices and sit below the tier's monthly spend cap. We set one under **Organization limit** and one for each workspace under **Workspace limits**, using **Set limit** or **Adjust limit** beside **Monthly spend limit**.

*Recipients.* Each limit needs an email recipient. We add a named address to **Email recipients** under **Organization limit**, which covers both kinds of limit. A workspace-level recipient would be enough for a workspace limit only. Recipients defined by role, such as all admins, aren't supported here.

*Margin.* Recorded spend can trail real usage by about 2 hours. Traffic can therefore exceed a limit, or the tier cap, before requests fail, and the excess is billed. We set limits somewhat under the amount we are prepared to pay.

*Multiple AWS accounts.* The Claude Console can't switch organizations on Claude Platform on AWS. An administrator who sets limits for a second organization signs out and reauthenticates through the AWS Console, using the IAM role for that organization's AWS account.